**The Chargebee plugin for Claude: an overview**

Chargebee is a plugin listed in the Claude marketplace under the tagline "Live billing intelligence for your revenue team". It connects Claude to a user's live Chargebee data of four kinds: subscriptions, invoices, customers and payments.

The plugin's marketplace listing says that users can put billing questions to Claude in natural language and get answers immediately. It names five example topics: renewal risk, payment failure patterns, credit note gaps, LTV (lifetime value) by billing cadence, and trial conversion.

The listing describes such answers as cross-references and gives a reason why they work. By its account, Chargebee holds the full commercial event chain in one linked data model. Payment events, plan changes, invoice records and cancellation reasons are, in the listing's words, "all connected, all timestamped".

The plugin lists 24 tools in total. Two are agent tools, named `docs_explanation_agent_as_tool` and `code_generation_agent_as_tool`. The other 22 are lookup tools, and each of their names begins with a prefix that places it in one of six groups:

- `customer_lookup`
- `data_lookup`
- `products_lookup`
- `subscription_lookup`
- `payment_intent_lookup`
- `invoice_lookup`

A full lookup tool name consists of the prefix, a hyphen and the specific tool name, as in `invoice_lookup-retrieve_invoice_tool`.